One skill, written for the team's most repetitive task, is the usual starting point for a home-built Claude Cowork plugin. A skill is a step-by-step playbook for Claude. The plugin grows from that first piece, and once a job is large enough to justify an isolated context, the team adds a subagent, a specialized assistant. Anthropic's Claude Cowork product guide reports this as the path that most teams take.